**Breakpoint first, system message second**

`cache_control` should mark the last block that stays identical across Claude Messages API requests. That block may end the top-level `system` field, end the tool definitions, or be a stable point in the message history. A mid-conversation system message is then appended after the breakpoint:

```json
[
  { "role": "user", "content": [
    { "type": "text", "text": "Review this migration plan: ...",
      "cache_control": { "type": "ephemeral" } }
  ] },
  { "role": "system", "content": "Answer in bullet points from now on." }
]
```

The new instruction lies beyond the cached prefix, so the prefix hash does not change and the cache hits.